A corporate development manager hands over a spreadsheet with one market size, while an industry article online gives a different one. She wants to know which number ends up on the slide and whether she will be told.

For inconsistent or conflicting source data, the pitch-deck skill in Anthropic's financial-services GitHub repository, part of the Pitch Agent plugin, sets out four steps for Claude. Data explicitly provided in the task files comes first, so her spreadsheet takes priority. If data from other sources is used, such as web search or external documents, it must be flagged to the user. Any discrepancies are documented explicitly. Finally, a footnote is added explaining the choice of data source, so a reader of the slide can see where the figure came from.